**Are proxy settings and forward proxy settings the same topic for MCP tunnels?**

*Splitting the Claude Enterprise tunnel work between our platform and network engineers. "Proxy" shows up for both, and I assumed it was one list.*

They fall under two separate reference topics. The configuration of a Claude Enterprise MCP tunnel covers proxy settings and chart values. Its network requirements cover hostnames, ports, and forward proxy settings.

A reasonable split gives configuration to the platform engineer who runs the tunnel, which is set up with Helm or Docker Compose, and gives network requirements to the network engineer. If the platform engineer will also set up OAuth sign-in through the tunnel, they need a running tunnel with a configuration they can edit and a route to the MCP server.